**Compaction**

Compaction is a context engineering strategy for long-running agents. It distills the contents of a context window into a high-fidelity summary, so the agent can continue with minimal performance degradation once the conversation gets long. Anthropic's API provides a first-party implementation called server-side compaction, and Claude Code uses compaction in production for long conversations. In a research agent, the problem it targets is the long analytical conversation.